**`image` and `document` blocks in Amazon Bedrock session messages**

`image` and `document` blocks in a `user.message` for a Claude Managed Agents session on Amazon Bedrock (beta) must carry their content directly. An image is given as base64 data. A document is given as base64 data or as text. Amazon Bedrock takes neither kind by URL or by file ID. A base64 document has to be a PDF, with `media_type` set to `application/pdf`.

```json
{
  "type": "document",
  "source": {
    "type": "base64",
    "media_type": "application/pdf",
    "data": "<base64-encoded PDF>"
  }
}
```